A graduate student, Farid, is collecting examples of hard engineering problems that have been posed to AI agents, and he needs each one's input and output stated precisely. The agentic task that Anthropic scoped with Diode Computers, described on December 12, 2025, is one such example. The input was the documentation for a chip. The output was a full reference design for that chip, written in Zener, Diode's language for describing printed circuit board schematics. To do this correctly, Claude had to read through many pages of documentation and understand dense technical writing and figures. It then had to write a full configurable schematic that expressed all of the chip's configurations and operating modes.